A beekeeping advice app on Claude has an eval script that ends each run by patching a home-made table of scores per case per round. One interrupted run left that table disagreeing with the raw results, and the developer no longer trusts it.

In Claude Platform's eval hill-climbing workflow (`/claude-api hillclimb`, a loop of changing the app and rerunning a fixed eval), the runner has no such job. The cross-round table, `trajectory/scores.tsv`, is never written by the runner. The report builder derives it from each round's `results.jsonl`, the file with one line per case per repeated run. Both the full builder and the lite builder compute it identically, so the choice between them doesn't change the numbers.

The developer can delete his table-patching code. A table computed from the result rows can't drift away from them.